"Plan the move of our mobile game to the new save system," a producer types into the studio's planning tool, which runs on Claude Opus 5.6. The plan lists sensible steps, but it has no dates, no pause between release stages, and a duration far too short for three programmers.

The cause is a short note that the Claude API adds to the system prompt, giving Claude Opus 5.6 its approximate writing speed. When handed a task, the model usually estimates as if it will do the work itself, and its plans might omit timelines and waiting periods, such as those of a rollout.

The fix is in the request. Ask for a timeline outright and name who does the work:

```text
Include a timeline. Our three programmers will do this work, not you.
```